**Q: Is there something on the Claude marketplace for managing LinkedIn through chat?**

Yes. Taplio has a plugin listed at claude.com/marketplace/plugins/taplio, and its pitch is "Run your LinkedIn by talking to Claude." The listing names three jobs: scheduling content, pulling inspiration from what Taplio describes as a database of 5M+ viral posts, and getting your analytics as plain answers. You ask in plain language, and Taplio says it does the work without tab switching or copy and paste. The plugin needs a Taplio account on a plan that includes API access, with your LinkedIn connected.